A legal team reviewing a subscription deal needs the contract measured against its own recorded positions, not against fixed numbers. Those positions live in `~/.claude/plugins/config/claude-for-legal/commercial-legal/CLAUDE.md`, and Claude compares them with the contract's terms in six areas: how auto-renewal works, how prices escalate, data portability and exit, uptime and the service level agreement (SLA), subprocessors, and service changes and deprecation. This six-part overlay, with its instruction against hardcoded thresholds, comes from the saas-msa-review skill in the commercial-legal plugin of Anthropic's claude-for-legal GitHub repository.